**I'm new to this and have a pile of messy notes about our business. Can Business Context Skills - Automations.app turn them into something I can reuse?**

The plugin includes a skill for that purpose, called `business-context-intake`. Business Context Skills - Automations.app is listed in the Claude marketplace, and its listing says this skill turns business notes into clear, reusable context records.

The listing names five elements that the records contain: facts, evidence, scope, owner and effective dates. A record therefore holds more than the statement from your notes. It also carries the evidence, the scope it applies to, an owner and the dates on which it is in effect. The intake skill is one of the plugin's 12 business context skills.